**`advisor_tool_result_error`**

`advisor_tool_result_error` is the content type that reports a failed consultation in the Claude API's beta advisor tool, which lets the request's model ask an advisor model for guidance. It takes the place of the advice as the `content` of the `advisor_tool_result` block. Its `error_code` field is one of `max_uses_exceeded`, `prompt_too_long`, `too_many_requests`, `overloaded`, `unavailable`, `execution_time_exceeded` or `model_not_found`. Going over the tool's `max_uses` cap on consultations per request produces this `content`:

```json
{"type": "advisor_tool_result_error", "error_code": "max_uses_exceeded"}
```